**Organization settings > Connectors and interactive connectors**

Organization settings > Connectors is where owners on Claude Team and Enterprise plans can disable specific tool calls that render interactive connectors. Interactive connectors are connectors that open live apps, such as dashboards, task boards or design tools, directly in a Claude conversation rather than returning only text. The control works on specific tool calls and is an admin control for plan owners.